A hand-written `while True:` loop around `client.messages.stream(...)` is the Anthropic Python SDK pattern for per-token streaming with tools when the Python tool runner (`client.beta.messages.tool_runner(...)`) is not in use.

```python
while True:
    with client.messages.stream(
        model="claude-opus-5-6",
        max_tokens=64000,
        tools=tools,
        messages=messages,
    ) as stream:
        for event in stream:
            if event.type == "text":
                print(event.text, end="", flush=True)
        response = stream.get_final_message()
    # handle response.stop_reason, validate inputs, append history
```

Every user-defined tool in `tools` should carry `"eager_input_streaming": True`. The application owns three duties in this design: validating tool inputs, acting on each stop reason, and appending the conversation history.